**`terraform import` for `anthropic_beta_agent`**

The `anthropic_beta_agent` resource, which represents a Claude Managed Agents agent in the Anthropic Terraform provider, supports import. The `terraform import` command takes two arguments: the resource address in the Terraform configuration and the ID of the existing agent. In the example below, the address is `anthropic_beta_agent.example_beta_agent`, and `<agent_id>` is a placeholder for the agent's ID.

```shell
terraform import anthropic_beta_agent.example_beta_agent '<agent_id>'
```